Before permanently deleting files, Claude asks the user by default, Anthropic states in its product overview, and it is designed to stay within the folders and tools it has been allowed to use. Anthropic labels these access controls. A user who also wants to see the plan and approve it first can switch on the permissions settings, after which Claude waits for a go-ahead. Redirecting or stopping it remains possible at any moment.